Position zero of `messages` is closed to system instructions in the Claude Messages API, even on the select models that accept mid-conversation system messages. A persona or rule needed from the outset is written like this in the request body:

```json
{
  "system": "You are a patient chemistry tutor.",
  "messages": [{"role": "user", "content": "What is a mole?"}]
}
```

The restriction covers any `role: "system"` message with `text`, `tool_addition` or `tool_removal` blocks. These are the messages said to carry content, and their placement rules are enforced with 400 errors.